"If we drop the separate returns agent, where does the check on whether an item can be returned end up?" an operations lead at an online retailer asks his developer. The developer points to the recorded example run of the support-desk example in Anthropic's anthropics/single-agent-loop-kit repository on GitHub. In that run, the v1 change merged the returns subagent into the main agent, and return eligibility was enforced inside the `create_return` tool, so the check sits in the tool that creates the return.

The same change reworked routing. The returns route and the router rules were removed, and the router, which is the component that had the returns route, was allowed to answer and call tools itself. The note recording these decisions is `results/v1/change.md`, and the run's folder also keeps `fold-returns.diff`.